Helm is the deployment route for teams that run MCP tunnels for Claude Enterprise on Kubernetes. Its setup procedure deploys the tunnel and includes a test tool call. In the upgrade steps, Helm commands use `values.yaml` and the name `mcp-tunnel` unless a step says otherwise, and an install with another name substitutes that name. Helm doesn't check the signatures on Anthropic's chart and images, so verify them before each install or upgrade.